The maintainers of an invoice-parsing service already run everything through pytest. They want to grade the quality of the service's Claude calls, but they fear this means adopting a separate testing framework with its own layout. It does not.

An eval for a Claude app needs a runner, the piece that executes the app against each input example so the output can be graded. The runner is usually a plain Python script, but it can equally be a CLI, a pytest suite, or whatever fits the stack. When they use `/claude-api build-eval` from the `claude-api` skill, Claude reads how the codebase is already structured and fits the eval into it rather than imposing a framework. For this team a pytest suite is a natural fit, while a project built around command-line tools could get a CLI.